A hospital training coordinator held a Claude workshop on February 17, 2026, and wants to see which projects were busy on that one day, without the rest of the week mixed in.

Her administrator can call the Claude API's Get Chat Project Usage endpoint (beta, Claude Enterprise plan, API key with the `read:analytics` scope) and set the `date` query parameter. It selects a single day, written as YYYY-MM-DD and read as a UTC date, so the day follows UTC rather than the hospital's local clock. The earliest accepted value is 2026-01-01. A request uses either `date` or `starting_date` (the parameter that opens a date range), never both, so the administrator leaves `starting_date` out.

```bash
curl "https://api.anthropic.com/v1/organizations/analytics/apps/chat/projects?date=2026-02-17" \
    -H 'anthropic-version: 2026-10-21' \
    -H "Authorization: Bearer $ANTHROPIC_API_KEY"
```